Pods labeled `setup` under `app.kubernetes.io/component` in the Claude Enterprise MCP tunnel Helm chart need three kinds of outbound connection: DNS, the Kubernetes API server, and either `api.anthropic.com` on port 443 or the forward proxy. Pods labeled `cert-renew` need only the first two. On a cluster with default-deny egress, the operator writes the rules for both groups, selecting the pods by that label.